**We've decided to deny `cdnjs.cloudflare.com`, `unpkg.com` and the other script hosts that Claude artifacts use. Reject or drop?**

Reject, and make it fast. Artifacts in Claude Desktop and claude.ai can request JavaScript libraries such as React from six hosts: `cdnjs.cloudflare.com`, `cdn.jsdelivr.net`, `cdn.tailwindcss.com`, `code.jquery.com`, `unpkg.com` and `cdn.plot.ly`. A fast rejection makes a blocked library request fail at once. The same advice applies to the Google Fonts hosts, `fonts.googleapis.com` and `fonts.gstatic.com`. Be aware of what the block costs: rejection only changes how quickly the request fails. The parts of an artifact that need the library still won't work, because a blocked library, unlike a blocked font, has no fallback.